A `tool_call` entry in a `/claude-api build-eval` trace file records a single tool invocation by the Claude app under test. Its `name` identifies the tool and its `content` holds the arguments, pretty-printed. Whatever the tool sent back gets a separate `tool_result` entry with `role` and `content`. Extended thinking never forms a turn of its own; it goes in the optional `thinking` field of the assistant or `tool_call` turn that it preceded.

```json
{"role": "tool_call", "name": "get_quote",
 "content": "{\n  \"symbol\": \"AAPL\"\n}",
 "thinking": "Need the current price."}
```